**Group installation settings override the organization-wide value**

A group installation setting in the Claude Enterprise Plugins API takes precedence over the organization-wide setting for that group's members. Organization-wide `not_available` therefore does not by itself withhold an organization-owned plugin from everybody. List the settings with `GET /v1/organizations/plugins/{plugin_id}/installation_settings`, then remove each group setting or change it to `not_available`, issuing the writes one after another and never in parallel. The procedure is reversible: removing the organization-wide setting puts the plugin back on its marketplace's default. It does not keep a plugin already in a Claude Tag Bundle from loading there.